While testing her Model Context Protocol (MCP) client against three sign-in providers, Aaliyah notices that two of them name themselves in the login response and one does not. She wonders whether the third is broken and whether her own check is optional.

MCP proposal SEP-2468 (created 2026-03-25) sets different strengths for the two sides. Clients MUST validate the issuer (`iss`) parameter, which identifies the authorization server, if it is provided. Authorization servers supporting MCP scenarios only SHOULD send it. The reason for the asymmetry is practical: not every authorization server sends the parameter.

The silent provider is therefore skipping a recommendation, while Aaliyah's validation of any `iss` she receives is required. Future SEPs and releases may raise the server's SHOULD to a MUST, so she should follow the current MCP specification and its changelog.